An uploaded file attached to a Terraform-managed deployment lands at `/mnt/session/uploads/<file_id>` in the container unless another location is chosen. The location is changed with `mount_path`, while `file_id` identifies which earlier upload to mount. In the Anthropic Terraform provider, both strings are set inside `resources.file` of the `anthropic_beta_deployment` resource. The fragment below omits `mount_path` and so relies on the default.

```terraform
file = { file_id = "<file_id>" }
```